**Exit code 1 from `ant`, yet the resource was created**

An `ant` CLI command can exit with code 1, leave stdout empty, and still have created or changed a Claude API resource. Stderr then holds an error along with the response body. One cause is a GJSON path in `--transform` that matched nothing in that body, a failure that comes after the request has gone out. Single-resource commands behave this way, and so do list commands using `--format raw`.